Disabling web fetching and disabling web searching are two separate steps when a Claude Managed Agents (beta) toolset is built in Java. One config object is built per tool, and `.addConfig(...)` is called once for each. The object for `web_fetch` is a `BetaManagedAgentsWebFetchToolConfigParams`, while `web_search` uses `BetaManagedAgentsWebSearchToolConfigParams`.

```java
var fetchOff = BetaManagedAgentsWebFetchToolConfigParams.builder().enabled(false).build();
var searchOff = BetaManagedAgentsWebSearchToolConfigParams.builder().enabled(false).build();

var toolset = BetaManagedAgentsAgentToolset20260401Params.builder()
    .addConfig(fetchOff)
    .addConfig(searchOff)
    .build();
```

The `.enabled(...)` value should be true only for an agent whose described job requires the web.